A secondhand concert ticket tracker, written in Python, asks Claude to search the web for a show's current resale range and return it as JSON. Now and then the parsed result looks like Claude's working notes from before the search, not its final answer.

The cause lies in how the SDK reads the reply. Structured outputs, set through `output_config.format`, make Claude's answer follow a JSON schema. When server tools such as web search are in the same request, the response can hold several `text` blocks, and an earlier one can contain JSON or text that Claude wrote around the tool call. The parse helpers in the Python and TypeScript SDKs read the first `text` block, so they can pick up that earlier content.

The tracker should send these requests with `client.messages.create()` and take its JSON from the last `text` block.